**Q: I'm new to Claude Code plugins. A coworker sent me a plugin name and the marketplace it comes from, but I haven't added that marketplace. Do I need to do that as a separate step first?**

Not since Claude Code 2.1.275, which added a `--marketplace` option to the `/plugin install` command:

```
/plugin install <plugin> --marketplace <source>
```

Put the plugin's name in place of `<plugin>` and the marketplace's source in place of `<source>`. The command offers to add the marketplace before it installs the plugin, so adding the marketplace and installing your coworker's plugin can both start from this one command.